Noor has spent an afternoon tracking down a bug in a patient-intake app inside a Claude Code cloud session, and she wants a colleague to look at how the work went. The session can't be shared, so she has started retyping the key steps into a message.

Her employer's Claude Enterprise organization has the unified HIPAA configuration applied. Under it, session sharing is off, and turning cloud sessions on doesn't change that: sharing has its own control. An Owner turns on **Share cloud sessions** at **Organization settings > Data and privacy**.

That is a different page from **Organization settings > Claude Code**, where the **Cloud sessions** toggle is found. Noor asks an Owner for that specific setting, and until the Owner turns it on, her cloud sessions can't be shared.